**Q: New to this plugin, sorry if it's obvious. Does Brand Voice include any examples of content being rewritten, or something that explains how tone gets chosen?**

It has a reference file for each. In Tribe AI's Brand Voice plugin for Claude Cowork, the `brand-voice-enforcement` skill orchestrates enforcement, meaning that AI-generated content is written against your brand guidelines. Its `references/` folder holds two files. The first, `before-after-examples.md`, contains content type transformation examples. The second, `voice-constant-tone-flexes.md`, contains a tone matrix and the "We Are / We Are Not" framework, which the plugin's README describes as giving Claude a clear operating boundary.